Which Claude workspace receives a call made through Claude Platform on AWS? The destination is decided by an identifier that the caller must provide, because the client has no fallback value for it. That identifier is the workspace ID, and the environment variable that holds it is `ANTHROPIC_AWS_WORKSPACE_ID`. The TypeScript client below relies on that variable, together with `AWS_REGION`, being present.

```typescript
import AnthropicAws from "@anthropic-ai/aws-sdk";

const client = new AnthropicAws();
```